**A teammate told me prompts sent through Claude Platform on AWS always stay on AWS infrastructure. Is "always" right?**

It depends on the workspace's creation date. With Claude Platform on AWS, Anthropic processes and stores your content, such as prompts and outputs, on AWS infrastructure. Older workspaces are the exception: if a workspace was created before September 18, 2026, 00:00 UTC, Anthropic might process and store that content outside AWS.

Note who does the work in both cases. Anthropic operates this platform, unlike Amazon Bedrock, where AWS runs the inference stack. Anthropic's data use policies at https://www.anthropic.com/legal describe how content and metadata are processed and stored.